While grading homework, a teaching assistant keeps circling the word "Obviously" and wonders how to explain the objection when the step really is easy. Anthropic's math-olympiad skill, published in the claude-plugins-official repository on GitHub, covers this in its guide for polishing verified proofs. It files "It is trivial to see that…", "Obviously…" and "A standard argument shows…" under the heading "proof by intimidation", one of the faults its presentation agent should flag and fix. The argument it offers suits the margin of a homework page: if the step is trivial, one sentence suffices, so the author should write that sentence. The assistant can ask students to replace each such phrase with the actual one-sentence justification.